A DevOps engineer finished testing against a staging address and blanked the variable to go back to the normal one. Now `claude mcp list` reports `'url' is not a valid URL` for the team's tool server.

The cause is how Claude Code expands variables in `.mcp.json`, the project file that defines MCP (Model Context Protocol) servers. His entry reads:

```json
"url": "${API_BASE_URL:-https://api.example.com}/mcp"
```

The `${VAR:-default}` form uses the default only when the variable is unset. A variable holding an empty string counts as set, so the reference expands to nothing and the whole `url` becomes `/mcp`, which explains the error. To get `https://api.example.com` back, he needs to unset `API_BASE_URL` entirely. Assigning it an empty value will keep producing the invalid URL.